Claude Fable 5's context window holds 1M tokens, which translates to roughly 555k words or 2.5M Unicode characters. That conversion applies to the current tokenizer, which arrived with Claude Opus 4.7. Models that came before it fit more text into the same count, about 750k words per 1M tokens. A smaller reference point for Claude context sizes puts 200k tokens at roughly 150k words.